**The fourth arm: changes on the request that triggers compaction**

The fourth arm of Anthropic's triage-agent test, six Claude Sonnet 5 sessions run on August 25, 2026 with the Claude API's 5-minute prompt cache, switched effort from low to the default and added a tool on the very request that triggered the first compaction. Compaction runs a summarization pass over the context. In this arm, the pass could not read the 81,000-token context from the cache and had to write it, for $0.21 USD. Where the same changes were held until the first request after compaction, the pass cost $0.04 USD.